Phase 2 of the `build-mcp-server` skill, in Anthropic's mcp-server-dev plugin, tells Claude to be opinionated and recommend one deployment path based on the developer's earlier answers. The default recommendation is a remote streamable-HTTP MCP server, meaning a hosted service that speaks the Model Context Protocol (MCP) over streamable HTTP. The skill calls it the recommended path for anything wrapping a cloud API and says to choose it unless the server must touch the user's local machine.